**Why any MCP server instance can take any request**

Scaling a service horizontally is simple when no request depends on state held by one particular instance. The Model Context Protocol gets there by making its simplest interaction model the default: requests are self-contained, and no initialization handshake is required first. This lowers the barrier to entry, cuts complexity for the most common cases, improves resilience and aligns MCP with cloud-native architecture. The guiding idea is called "pay as you go", and the proposal built on it is SEP-2575 (created 2025-06-18). It records the accepted design only, so the current specification should be checked for binding requirements.